**Q: Does metrics-review treat every metric in isolation?**

It does not. Beyond the per-metric analysis, the metrics-review skill in Anthropic's Product Management plugin has Claude identify correlations by asking three questions. One is whether changes in one metric correlate with changes in another. Another is whether there are leading indicators that predict changes in lagging metrics, that is, numbers that move earlier and signal what slower-moving numbers will do. The third is whether segment breakdowns reveal that an aggregate trend is driven by a specific cohort, so that a shift in an overall figure can be traced to one group of users.